Sachin Malhotra, writing in September 2026 about test impact analysis at Anthropic, explained why the company's continuous integration (CI) jobs grew 25x over a six month period. Code writing and pull request (PR) review had both accelerated, the number of tests across the codebase grew 10x, and only a nominal number of engineers were added. He cautioned readers trying to do the math that not every test runs on every PR at Anthropic.